**`ArgumentError` from `MessageParam.new` in Ruby**

*Is `Anthropic::MessageParam.new` still usable in v2? And how do I give it a hash?*

Yes. In Ruby SDK v2 (Claude API version `2026-10-21`) it returns an instance of the class for the given role. You may also skip `role:` by building that class directly:

```ruby
Anthropic::MessageParam.new(role: :user, content: "Hello, Claude")
Anthropic::UserMessageParam.new(content: "Hello, Claude")
```

`MessageParam.new` accepts keywords only, so expand a hash with a double splat: `MessageParam.new(**hash)`. If you see an `ArgumentError`, check the role. It is raised when `role:` is absent or is something other than user, assistant, or system.